**Choosing between an upgrade and an override**

When a sync rejects a Claude Managed Agents deployment that no one edited, `ant --version` tells you where to look. Below 2.18.0, upgrade the Anthropic CLI, since some of those releases mistake `async_tools` in the deployment's response for a modification. On 2.18.0 or later, ask whether the deployment was paused or unpaused after the last apply, which includes a pause by the server following a failed run. Getting past that refusal takes `ant apply --force`, used only after the user confirms, on every occasion, that no other changes were made to the resources.